**Q: New to this. If my collector is briefly down, does the Claude API try sending its OpenTelemetry spans again, or are they gone?**

It tries again for certain failures. The Claude API retries a span delivery later, a limited number of times, when it hits one of these:

- a timeout
- a connection, TLS or DNS failure
- an invalid address
- a `408`, `429` or `5xx` response

A short outage that shows up as a failed connection or a `503` falls within that list. Failures outside it get no retry, so a `401` caused by a wrong authentication header is not attempted again. Since the retries are limited in number, they don't guarantee that spans survive a long outage.